**Credential-free installs from a public repository**

A plugin living in a public git repository can be installed in Claude Code by someone who has never signed up with a git host. The marketplace operator makes this work by writing the entry's address as a full `https://` URL, which leads Claude Code to clone anonymously over HTTPS. Two entry source types behave this way, `url` and `git-subdir`. The repository must be public, and `owner/repo` shorthand in a `git-subdir` entry doesn't count as an `https://` URL.